**My Compliance API export hit a 429 halfway through paging. Do I move to the next cursor or start over?**

Do neither: keep the cursor you have. A request rejected with 429 Too Many Requests returned no data, so the pagination cursor that came from your last successful page still marks the right position. Wait the number of seconds given in the `retry-after` header and resend the request with that same cursor.

In code, update the stored cursor only after a page arrives successfully, and leave it untouched in the 429 branch. If `retry-after` is missing, back off exponentially from 1 second up to 60 seconds, still holding the cursor where it was.